**My `terraform apply` for Claude Gateway on Cloud Run finished cleanly. What's left to do?**

A few OAuth and config steps remain after deploying the module from `examples/gateway/gcp/terraform` in anthropics/claude-code. Start by reading two outputs:

```bash
terraform output service_url
terraform output oauth_redirect_uri
```

Register the redirect URI on your Google OAuth client. Then open `../gateway.yaml`, the gateway config one directory above the Terraform files, and make sure `public_url` matches the host. The README has you leave `public_url` at its placeholder for the first apply, then set it to the `run.app` URL from `service_url` or to your load balancer hostname and re-apply.